**`Anthropic\Core\Exceptions\AnthropicException` for a bad `ANTHROPIC_PROFILE`**

`Anthropic\Core\Exceptions\AnthropicException` is thrown by `new Client()` in the Anthropic PHP SDK release for Claude API version `2026-10-21` when the environment variable `ANTHROPIC_PROFILE` names a profile that is missing or invalid. The variable is consulted when no credential argument is passed and neither `ANTHROPIC_API_KEY` nor `ANTHROPIC_AUTH_TOKEN` is set.

```php
// ANTHROPIC_PROFILE names a missing profile
$client = new Client(); // throws AnthropicException
```

Earlier versions of the SDK skipped such a profile.